**Q: We've got one platform team looking after Claude in a bunch of Slack channels. Do I have to add each person to each channel as a Claude Tag channel manager, or can I use a group?**

Use a group. Under **Add managers** on a channel's page, you can pick a group from `claude.ai/admin-settings/groups`, and the same group can manage several channels. You still name managers one channel at a time. People you add individually join that channel's default group instead.

Watch the access levels: adding a group changes nobody's level. The channel manager role, an Enterprise plan feature, works only for members on the **Custom roles** access level, so make sure the group's members are on that level.